A sandboxed command started by root keeps a full set of capabilities within the seccomp helper's nested user namespace on Linux, so what upholds the filesystem policy in that case is the helper's namespaces filter rather than any lack of capabilities. Started by an ordinary user, the same command has none. For that reason Anthropic Sandbox Runtime (srt) recommends a non-root caller whenever one can be chosen.